The "Watch items" part of a Mode 1 summary, as defined by the amendment-history skill in Anthropic's claude-for-legal commercial-legal plugin, flags anything in a contract's amendment chain that looks inconsistent. The skill gives four examples: an amendment modifying a provision that was already deleted, contradictory language between amendments, a party name that changed without a formal assignment, and a provision whose section number shifted across documents. Section references are required on every flag.